**Q: We like our C++ stack, we're just stuck on C++11. What kind of modernization is that?**

Anthropic's guide "How to prepare for AI-driven code modernization projects" would call it an uplift. The guide names three types of modernization, uplift, transform and reimagine, and says the desired end state determines which one a team is doing. An uplift is a same-stack version bump, and the guide's own example is C++11 to C++20. It is the choice when the stack is fine but the version has fallen behind, which shows up as end-of-life runtimes, unpatched security issues, or dependencies that can no longer be upgraded. The target, meaning the end state the modernized code must reach, is a runtime version and package set.